A developer translating an encoder hit a Python dictionary that looked up a handler function by the value's type, and she was tempted to rewrite it in a different structure. The run1-toml difference report in Anthropic's code-migration-kit-with-claude-code repository showed the cost. In its toml 0.10.2 comparison, restructuring that table forced the scratch port (Translation B) to delete `TomlNumpyEncoder` and weaken `TomlPreserveCommentEncoder` to duck typing.

Amendment 5 proposed adding a rule to rulebook section S2: Python type-keyed dispatch dicts (`{type: fn}`) map to `Map<string|Function, fn>`. Keys would be constructor references for classes plus `_py_type` tags:

```ts
'str' | 'bool' | 'int' | 'float' | 'list'
```

`_py_type` would become a shared, spec'd helper. According to the report, subclass contracts that mutate the table (numpy, CommentValue) depend on this mapping.